After Claude reports that every section of her drug trial protocol has been written, a medical writer looks for one complete document to send to her team and finds only separate pieces.

That outcome matches the closing notes of Step 4 in the clinical-trial-protocol skill, part of the healthcare plugin in Anthropic's anthropics/healthcare repository. Step 4, named Clinical Protocol Operations and Statistics, generates the final protocol sections. Its notes state that the sections are "now generated but not yet concatenated" at that point.

The pieces sit in three files: `waypoints/02_protocol_foundation.md` from Step 2, `waypoints/03_protocol_intervention.md` from Step 3, and `waypoints/04_protocol_operations.md` from Step 4. To get a single document, she must proceed to Step 5, which joins them and creates the final concatenated protocol in `waypoints/protocol_complete.md`.